**I'm new to the earnings-reviewer plugin. What exactly is Claude told to do to track down a company's newest earnings release?**

The workflow of the plugin's earnings-analysis skill, in Anthropic's anthropics/financial-services repository, sets four mandatory steps:

1. Write down today's date explicitly, as in the example "Today is October 29, 2024."
2. Search for "latest earnings," using web search or the company's investor relations site.
3. Verify the release date by calculating whether it falls within the last 3 months from today.
4. Identify the quarter by reading the title or headline and the release date on the document itself.

In the fourth step, Claude is also told to confirm that both the quarter name and the date are recent.